A marina's berth-booking assistant notifies the harbour master by text when the agent stops to wait. The developer triggers that text on the session pausing, and wonders whether the trigger will hold up once async tools are added.

It may not. In Claude Managed Agents, a tool call can evaluate to `ask`, meaning it needs the client's permission. Normally the session then goes idle, emitting `session.status_idle` with a `stop_reason.type` of `requires_action`, until a `user.tool_confirmation` arrives. With async tools only that one call waits, and the idle might never come.

The dependable signal is the tool-use event. In the TypeScript SDK's stream loop, watch for `agent.tool_use`, `agent.mcp_tool_use` or `agent.custom_tool_use` with `event.evaluated_permission === 'ask'`, send the text then, and reply with `user.tool_confirmation` using `event.id` as `tool_use_id`. This works whether or not the session idles.